A nonprofit communications director, Samuel, has compared his organization's publishing with two similar groups and now needs to turn the differences into ideas. The competitive-brief skill in the marketing plugin of Anthropic's knowledge-work-plugins repository names five places to find content opportunities and says what each one signals:

1. Topics they cover that you do not are potential gaps in your content strategy.
2. Topics you cover that they do not are potential differentiators to amplify.
3. Formats they use that you do not are format gaps that could reach new audiences.
4. Audience segments they address that you do not point to underserved audiences.
5. Search terms they rank for that you do not are SEO (search engine optimization) content gaps.

Four of these look at what Samuel lacks, and the second looks at what he already has. The skill runs with `/competitive-brief`.